**Q: Our team labels every beta dependency in the codebase. Which Claude features are beta no matter which provider we pick?**

Put compaction, context editing and OpenTelemetry SDK spans on that list. Each is in beta on the Claude API, Claude Platform on AWS, Amazon Bedrock, Google Cloud Vertex AI and Microsoft Foundry, so switching providers neither removes them nor makes them GA. SDK spans are the tracing spans that the SDKs emit inside your own application.

Compaction has a model-specific gap on Bedrock. The docs don't list Claude Fable 5.2 or Claude Mythos 5.2 there for on-demand, background or keep-tail compaction. If you run either model on Bedrock, leave those three compaction modes out of your plan.